smooth-ux is the one skill included in the Smooth UX plugin, which Thinh Le publishes in the Claude marketplace. According to its description, the skill makes a web app "feel responsive and alive." It spells this out in concrete terms: clicks answer with pressed, busy and done states, predictable actions update optimistically and revert on failure, and slow data is shown as content-shaped skeletons.